**Q: My Zoom meeting bot runs in a Docker container and gets no audio at all. It's built on the Linux Meeting SDK. What should I try?**

Create a file called `zoomus.conf` in `~/.config` before you run the app. That is the fix for no audio in Docker given by the Meeting SDK Linux reference in the partner-built Zoom plugin (anthropics/knowledge-work-plugins). The file needs a `[General]` section containing the setting `system.audio.type=default`. These two commands make the directory and write the file:

```bash
mkdir -p ~/.config
echo -e "[General]\nsystem.audio.type=default" > ~/.config/zoomus.conf
```

The resulting `~/.config/zoomus.conf` has two lines:

```
[General]
system.audio.type=default
```